**I've written a few import scripts, and I assumed accounting CSVs all use "Date", "Amount", "Type" as headers. Don't QuickBooks and Wave follow that?**

They don't, according to the gotchas file of the cash-flow-snapshot skill in Anthropic's Small Business plugin. It says QuickBooks CSV exports use "Transaction Date", "Amount" and "Transaction Type", while Wave uses "Date", "Amount" and "Account Type". Only "Amount" is common to both, and neither matches "Date", "Amount", "Type" in full. The file warns that rigid parsing which requires exact names like those fails silently. For that reason the skill has Claude fuzzy-match the headers and confirm the mapping with the user.